**Project-level work in Sanity from Claude**

Work above the level of individual documents has its own group of tools. Projects are covered by `create_project`, `list_projects` and `get_project_studios`; organizations by `list_organizations`; datasets by `create_dataset` and `list_datasets`; embeddings indices by `list_embeddings_indices`; and CORS origins by `add_cors_origin`. These eight project, dataset and configuration tools are part of the Sanity connector, the Claude marketplace listing for managing structured Sanity content from Claude.